Tool results and other answers from an MCP server can contain an access token that the MCP server wrote into them, and a self-hosted Claude Managed Agents server doesn't always remove it. A token that stays in the answer joins the session history. From there it reaches your inference provider (the service that answers model calls), your workers, your database, the database's backups, and anyone who can read the session.